Deleting a memory store is an example of a Claude API call that fails from a cloud sandbox with `limited` networking whoever owns the key. In Claude Managed Agents (beta), it fails with a key from the session's organization (the one that runs the session) and it fails with a key from another organization. Some calls under the limited-sandbox restrictions work this way, so changing the key's owner does not help. Such a call has to be moved out of the sandbox.